**Briefing for users of [Retiring] Intuit QuickBooks in Claude**

**What is changing.** The Intuit QuickBooks listing on claude.com states that "[Retiring] Intuit QuickBooks will be deprecated in January."

**What to do.** Anyone who uses the retiring version should connect Intuit QuickBooks. Per the listing, that is how users migrate and keep using QuickBooks in Claude.

**Selected capabilities of the Intuit QuickBooks Plugin**

- *Several companies.* A user who manages more than one company can move between them within one conversation.
- *Payroll.* The plugin gives fast read-only answers on payroll and lets users look up payroll details. When needed, a user can also add an employee or set base pay.
- *QuickBooks Capital.* Read-only answers cover this area too. Users can check their QuickBooks Capital loans and see peer lending benchmarks.
- *Accounts.* The listed tools include `accounts_balances`, `accounts_create`, `accounts_get`, `accounts_search` and `accounts_update`.
- *Attachments.* Three tools carry the `attachments_` prefix: `attachments_delete`, `attachments_search` and `attachments_upload`.

**Name check.** "Intuit QuickBooks" is the plugin to connect. "[Retiring] Intuit QuickBooks" is the one scheduled for deprecation in January.